**Q: Now that the fallback middleware is on my Claude client, can I delete the stop reason check from my streaming code?**

Keep it. Client-side fallback is beta SDK middleware that retries a refused Messages API request on the next model you list, and during streaming it adds that model's events to the open stream. Some refusals, however, aren't retried in a stream. Your code can therefore reach the end of a stream that was refused with no fallback model stepping in. Checking the stop reason is how you detect that. In Python, where you stream with `client.beta.messages.stream`, you already fetch the final message with `stream.get_final_message()` to read the serving model, so refusal handling should stay alongside that step.